Reaching a feature in the Zoom Video SDK for Windows means navigating to an object rather than constructing one. To get the local user, for instance, code calls down from the root SDK object to the session and then to the user:

```cpp
sdk->getSessionInfo()->getMyself()
```

The partner-built Zoom plugin for Claude, published in Anthropic's knowledge-work-plugins repository, explains this design in its Video SDK skill. It describes a tree of singletons running from the root object to individual features, and it names the design a service locator pattern.